**Telling Claude Code that a Python MCP tool is still working**

A tool that copies files can signal 1 after the first file and 2 after the second, so Claude Code keeps waiting rather than ending the call. With the MCP Python SDK, this takes an `async def` function and a `ctx: Context` parameter, imported with `from mcp.server.mcpserver import Context`. The name `ctx` can change, but the type cannot. The number must increase with each message, and the method that sends it is `report_progress`:

```python
await ctx.report_progress(1)  # after the first file
await ctx.report_progress(2)  # after the second file
```